An engineering lead at an events agency, Daniel, is deciding how calls in a new app get started: some clients want to book a slot days ahead, while others want spontaneous rooms. The Video SDK skill in the partner-built Zoom plugin (anthropics/knowledge-work-plugins) contrasts Zoom's two SDKs on this point.

With the Zoom Video SDK, no pre-creation is required. A session starts when the first participant joins with a topic, which is any string the developer defines. Scheduling does not apply, since sessions are ad-hoc.

With the Zoom Meeting SDK, the meeting must first be created through the API. Participants then join that existing meeting ID, which comes from the API, and meetings can be scheduled.

For Daniel, scheduled meetings point to the Meeting SDK, and the spontaneous rooms match the Video SDK's model.